**Daily standup summary routine (Claude Tag)**

The daily standup summary is a Claude Tag routine, a scheduled job, in which Claude posts a morning rollup of a Slack channel's open threads before the team starts the day. Set it up with:

```text
@Claude every weekday at 9am Pacific, post a summary of open threads in this channel and anything that looks like it's waiting on someone.
```

The words "waiting on someone" cause the rollup to surface actions instead of giving only a recap.